**Zoom Meeting SDK: how do I get participants to see videos in the host's arrangement?**

Call `EnableFollowHostVideoOrder()` on the `IMeetingVideoController`, the video controller returned by `GetMeetingVideoController()`. It makes participants follow the order that the host has set. The Zoom plugin's example for the Windows Meeting SDK uses three methods in turn: it asks `IsSupportFollowHostVideoOrder()` whether the feature is supported, turns following on by passing `true`, and then reads the current state with `IsFollowHostVideoOrderOn()`.

```cpp
if (videoCtrl->IsSupportFollowHostVideoOrder()) {
    videoCtrl->EnableFollowHostVideoOrder(true);
    bool isFollowing = videoCtrl->IsFollowHostVideoOrderOn();
}
```

In the example, both later calls sit inside the support check, so neither runs when the feature is unsupported.